**Q: Who holds the credentials for an authenticated MCP server: my app or Anthropic's side? I'm comparing the Claude Messages API with Managed Agents.**

That depends on the product. On the Messages API, the beta MCP connector leaves OAuth to you. Your code obtains the access token, refreshes it, and passes it as `authorization_token` in the Model Context Protocol (MCP) server's entry:

```json
{
  "type": "url",
  "url": "https://mcp.example.com/sse",
  "name": "example-mcp",
  "authorization_token": "YOUR_TOKEN"
}
```

That entry goes in `mcp_servers` on each request, alongside a matching `mcp_toolset` in `tools`. Claude Managed Agents, where MCP support is also beta, splits things up differently. The server is declared on the agent, and every session provides credentials by referencing a vault, so the agent definition contains no secrets.